A motion designer at an agency hears programmers describe a tool that decides how much model power each helper agent gets. His own days are filled with animation, video and social posts, so he assumes it has nothing for him.

The Abo Fles plugin in the Claude marketplace covers more than programming. Its `abofles` component works on coding, design and marketing tasks, and the listing names software, UI/UX, graphic, video, motion, 3D and social work among them. For every subagent, `abofles` makes two choices. One is the model, which can be haiku, sonnet, opus or fable. The other is the effort level, on a range that runs from low to max. Motion, video and social are all named fields, so the designer's projects fall within what the component is described as handling.